**I'm new to cursor pagination. My job polls the Compliance API Activity Feed, and I can't tell when it has read all the latest events or what to save for next time.**

A cursor is the activity ID that marks how far you have read. The Activity Feed returns activities newest first, and you move toward the present by paging forward with `before_id`.

Keep requesting pages that way and check `has_more` on each response. While it is `true`, you have more pages to walk. Once a response comes back with `has_more` set to `false`, you have caught up to real time. Take `first_id` from that final response as your new cursor, and use it as the starting point for the next catch-up walk by `before_id`.